# Deciding whether and how to load Token Weather

Token Weather lives in `claude-code/mods/token-weather` in the anthropics/claude-code-playground repository on GitHub. It is a Claude Code mod, the smallest of three there, made of one hooks module that reads real usage figures and draws a one-line context-window forecast above the prompt. It is shared as-is and is not an official Anthropic product.

**Does the setup qualify?** Two conditions apply. Claude Code must be version 2.1.287 or later, where mods load by default (the mod was built and tested on 2.1.280, and `claude plugin validate` passes on 2.1.285). The session must also be in a terminal, since the `AbovePrompt` component is drawn on the terminal surface only. No configuration or environment variables are involved.

**Is one session enough?** To try the mod once, clone the repository, check the plugin and load its folder directly:

```bash
git clone https://github.com/anthropics/claude-code-playground.git
cd claude-code-playground/claude-code/mods
claude plugin validate ./token-weather
claude --plugin-dir ./token-weather
```

**Should it be installed?** From the same `claude-code/mods` folder, add the folder as a local marketplace and install the mod from it:

```bash
claude plugin marketplace add ./
claude plugin install token-weather@claude-code-playground-mods --scope user
```

**Will it match Claude Code's own notice?** It may not. In the mod's test with Claude Haiku 4.5 on five 42 KB source files, the band moved from ☀ 18% to ☂ 67% to ☇ 81% over three turns. At 81%, Claude Code's notice showed 90%, because the notice counts toward the auto-compact point.